At a hardware manufacturer, firmware repositories arrive from several contractors, and each carries its own Claude Code extras. Employees add personal ones too. The tooling owner, Helga, spends Fridays deleting these by hand so that sessions behave alike across the team.

Customization lockdown replaces that chore. The Claude Code managed setting `strictPluginOnlyCustomization` blocks four kinds of customization when they come from user or project sources: skills, agents, hooks, and MCP servers. That covers what an individual adds as well as what a project supplies. Helga deploys the key from the Claude admin console (Claude for Teams or Enterprise plans), her MDM system, or a managed settings file.

One side effect deserves an announcement before rollout. Locking skills with this key also stops the skills that developers enable on claude.ai from syncing to Claude Code.